**Q: We uploaded a bunch of files months ago and only enabled CMEK for Claude this week. Whose key are those older files under now?**

They're under Anthropic's key, and they stay there. A customer-managed encryption key (CMEK) protects only data written after the key takes effect. Existing data, including prior chats, files, and sessions, isn't re-encrypted with your key.

The dividing line is the moment the key takes effect, which may be later than the moment you attached it. On Claude Platform and Claude Platform on AWS, a key attached to a workspace that's already in use can take up to a day to take effect, and data written in the meantime also stays under Anthropic's key.